Halfway through drafting chapter four of a training manual, Diego's writing tool condenses the chat. He wants it to resume mid-chapter and to know that he actually asked for a glossary, whereas an index was only the assistant's guess.

Two sections of the session memory format in the Claude Cookbook's "Session memory compaction" recipe (Claude API, Python, `claude-sonnet-4-6`) cover this. Session memory is the structured summary that replaces earlier messages.

```
## Active Work
What was in progress when the session ended. Include:
- The specific task being performed
- Direct quotes showing exactly where work left off
- Any partial results or intermediate state
## Pending Tasks
Remaining items the user requested that haven't been started.
Distinguish between "explicitly requested" and "implied/assumed."
```

Chapter four, a quote marking the stopping point and the partial draft belong in Active Work. Pending Tasks holds unstarted items, labeling the glossary "explicitly requested" and the index "implied/assumed."